**Training the query model for up to 100 epochs**

Once a scANVI model has been trained on annotated reference data, the query cells that need labels are mapped onto it and a query model is trained. In this step the epoch limit is 100 and weight decay is set to 0.0. Two calls come before training: `prepare_query_anndata` readies the query object, and `load_query_data` builds the query model from the reference.

```python
scvi.model.SCANVI.prepare_query_anndata(adata_query, scanvi_ref)
scanvi_query = scvi.model.SCANVI.load_query_data(adata_query, scanvi_ref)
scanvi_query.train(max_epochs=100, plan_kwargs={"weight_decay": 0.0})
```

These lines form the "Map query" part of `transfer_labels` in the scvi-tools label transfer reference of Anthropic's bio-research plugin.